No line of a request builder may assign a new tool list, yet turn five of a conversation can reach Claude Fable 5.2 with a different set of `tools` than turn four did. The Claude API's preserved-thinking check compares what was sent, so earlier `thinking` blocks then stop matching. One cause of this pattern is an MCP tool list that isn't pinned. A preserved-thinking migration treats it as an indirect change, which means such a harness does not qualify as having nothing to migrate.